"[Status unclear — confirm this meeting is still on.]" is the note a rep should find beside a meeting whose status is uncertain, and such a meeting stays in the weekly brief. Cancelled meetings are treated differently: they are left out silently, with no comment. Both instructions to Claude come from the edge cases in the briefing guide of the weekly-prep-brief skill, which belongs to the Common Room plugin in Anthropic's knowledge-work-plugins repository.